**Q: I've written my standards in the Practice Articulation Workbook. How do I know they're any good?**

Calibrate them, which is the final step of the Practice Articulation Workbook in Claude Academy's "AI Fluency for Creative Work" course. Take one of your older pieces and test your standards against it. The purpose is to make sure that the standards can actually tell adequate work from excellent work. Standards that an adequate piece and an excellent piece would satisfy equally have not passed that check. Writing the standards down therefore does not finish the exercise, because the test against your own past work comes last.